# Code review: running `ant apply` against Amazon Bedrock

A teammate submitted this script for the Anthropic CLI (`ant`) 2.15.0. The files it applies describe an agent, a memory store and a vault, and the change also edits the existing agent's `execution_identity`.

```sh
export ANTHROPIC_BEDROCK_REGION="<region>"
export AWS_BEARER_TOKEN_BEDROCK="<token>"
ant apply
```

**Reusing the files is correct.** Release 2.15.0 (2026-12-01) let `ant apply` create, update and archive agents and memory stores on Amazon Bedrock from the same files used elsewhere, as long as a Bedrock region is in use. `ANTHROPIC_BEDROCK_REGION` is the environment form of the `--bedrock-region` flag, and it sends requests to Amazon Bedrock in the named region.

**Blocking: the vault.** Amazon Bedrock has no skills, environments, vaults or deployments, and `ant apply` stops when it reaches one of them. Take the vault out of what this script applies.

**Blocking: the identity edit.** On Bedrock, an agent's `execution_identity` is sent only when the agent is created, and `ant apply` refuses a change to it. A memory store's `backend` follows the same rule, so check that value before the store is first created.

**Question: is the bearer token intended?** The pull request says that requests will be signed with the team's AWS credentials, but line 2 prevents that. When `AWS_BEARER_TOKEN_BEDROCK` is set, the CLI sends its value as a bearer token and doesn't sign requests. Remove the line to have requests signed with the credentials that the AWS default credential chain finds.